**I'm mocking HTTP for Go code that manages Claude Code RBAC group settings and ClaudeTag resources. I stubbed PUT for `Set` and PATCH for `Update`, and nothing matches. What does the SDK really send?**

It sends POST for both. In the Anthropic Go SDK's beta services under `client.Beta.Organization`, these write methods all use POST rather than PUT or PATCH:

- `ClaudeCode.ManagedSettings.RBACGroups.Set`
- `ClaudeCode.ManagedSettings.RBACGroupDefault.Update`
- `ClaudeTag.SlackChannels.Update`
- `ClaudeTag.SlackWorkspaces.Update`
- `ClaudeTag.Bundles.Update`

For example, `Bundles.Update` calls POST /v1/organizations/claude_tag/bundles/{bundle_id}.

Listing is consistent too. The `List` methods on `RBACGroups` (role-based access control groups), `SlackChannels`, `SlackWorkspaces` and `Bundles` use GET and return cursor-paginated `pagination.PageCursor` results, such as `*pagination.PageCursor[anthropic.BetaClaudeTagBundle]`. `RBACGroupDefault` has no `List` method.